Showing less of Claude's reasoning saves no money, and showing more of it never exposes the unsummarized original. On the Claude API, a developer pays for all the thinking that Claude performed before its answer, regardless of how much thinking text comes back. The raw thinking stays out of the response under every option. The setting that picks among those visibility options, without touching price or raw access, is the thinking `display` value.